**I've got request parsing and verdict responses working on my Inference hooks server. Is anything left before I call it done?**

Two pieces remain. The first is signature verification: requests to your AI security server (the endpoint that returns allow or deny verdicts for your Claude Enterprise organization) are signed with a signing secret, and your server should verify them. Rotating that secret is an immediate cutover with no overlap period, yet requests signed with the previous secret can still arrive briefly afterward, so handle the switchover.

The second is operational semantics, meaning how Inference hooks behave at runtime. For example, sustained failures attributable to your server trip a circuit breaker that stops enforcement, and an HTTP `413` from your server counts as a failure.